# Glossary: Terms Used When SPIFFE Workloads Call the Claude API

**Workload Identity Federation (WIF).** The mechanism that lets a workload holding a SPIFFE identity authenticate to the Claude API. On Anthropic's side it is built from three kinds of object: service accounts, federation issuers and federation rules. Whoever sets it up needs permission to create all three in the Claude Console for the Anthropic organization.

**SPIFFE ID.** The stable URI that SPIFFE, the CNCF workload identity standard, assigns to each workload. Its shape is `spiffe://<trust-domain>/<path>`. It travels in the token's `sub` claim, and it is the value that a federation rule is written to match.

**JWT-SVID.** A SPIFFE identity delivered as a signed JSON Web Token. WIF takes JWT-SVIDs from SPIRE (the open-source reference implementation of SPIFFE) or from any other SPIFFE-conformant issuer, as long as they are OIDC-compatible.

**X.509-SVID.** Another form of SPIFFE identity, and one that WIF does not accept. A workload that only has X.509-SVIDs needs access to JWT-SVIDs before it can federate.

**JSON Web Key Set (JWKS).** The published form of the trust domain's JWT signing keys.

**SPIRE OIDC Discovery Provider.** A standalone helper that bridges a SPIRE trust domain to standard OIDC. It publishes `/.well-known/openid-configuration` along with a JWKS endpoint, which lets a JWT-SVID validate the way any OIDC token does. A default SPIRE install leaves it out, so it is added as its own service next to SPIRE Server.

**`discovery` mode.** The federation issuer setting in which Anthropic reads an OIDC discovery document from a public HTTPS URL.

**`inline` mode.** The alternative to running a public discovery endpoint. You export the trust domain's JWKS and register it directly with the federation issuer.